A brand manager keeps a text file of reminders that she pastes into every request to Claude: company colors, typefaces, no jargon, short headlines. Her teammates forget to paste it, and their slides look different from hers.

Two Claude features replace the file, each covering part of it. The visual rules belong in a design system. Once her organization has set up its colors, type and components in Claude, deck and design artifacts come out on brand. Artifacts are the work that Claude builds and keeps open beside the chat, and she can refer to the system in a request: "Restyle this in our design system."

Her house style, meaning tone, layout habits and words to avoid, belongs in a skill. With the style in a skill, she teaches Claude her taste once and doesn't have to repeat it.